In-house users of Anthropic's claude-for-legal product-legal plugin normally see nothing about matters, because matter workspaces are off for them by default (`Enabled` is `✗` under `## Matter workspaces` in the practice-level CLAUDE.md) and practice-level context applies. A user who has turned workspaces on but has no active matter is asked to choose one with the command below, or to say `practice-level`. This check is part of the plugin's marketing-claims-review skill.

```
/product-legal:matter-workspace switch <slug>
```